**Quality standards for MCP server prompts**

Prompts defined in a Model Context Protocol (MCP) server, which are sets of user and assistant messages for clients to use, should meet three standards. They should be high quality, they should be well-tested, and they should be relevant to the overall purpose of the server. The recommended workflow reflects this: writing and evaluating the prompt comes first, and only afterwards is it defined in the server for clients to request.